**Q: I assumed `mcpb pack` just zips a folder and never looks at my manifest. Is that right?**

No, zipping is only half of what it does. According to the build-mcpb skill in the mcp-server-dev plugin, `mcpb pack` zips the MCP server's directory and also validates `manifest.json` against the schema. You run it like this:

```bash
npx @anthropic-ai/mcpb pack
```

An MCPB bundle is a zip archive with the `.mcpb` extension that packages a local MCP server with its runtime. Its `manifest.json` holds the server's identity, entry point, config schema and compatibility information. The same pack command ends both the Node and the Python build pipelines that the skill describes.